Suppose a Python script should keep a local zip of a plugin's newest version from the Claude Enterprise Plugins API. Downloads need a concrete version ID, so the script resolves `latest` first, then streams the archive into a file named after the plugin and version IDs. Using an Enterprise Admin API key with `read:plugins`, the streaming step is the Python SDK's `with_streaming_response.download` followed by `stream_to_file`.

```python
import anthropic

client = anthropic.Anthropic()
plugin_id = "plugin_01Hq3vX8kZcN2mB7pR4tY9wL"

version_id = client.organization.plugins.versions.retrieve(
    "latest", plugin_id=plugin_id
).id

with client.organization.plugins.versions.with_streaming_response.download(
    version_id, plugin_id=plugin_id
) as response:
    response.stream_to_file(f"{plugin_id}_{version_id}.zip")
```